Gus manages a car dealership's service desk and worries about two opposite mistakes. A careless request might erase something or launch hundreds of calls, and a slow approval might keep calls going when he needs them halted at once.

The ThunderPhone connector, which lets Claude work with AI phone agents in a ThunderPhone workspace, treats these cases differently. Deleting an agent, deleting a phone number, discarding a draft and starting a campaign all need a second confirmation step before anything changes. A campaign here is a run of outbound calls to a set of contacts. Pausing or stopping a campaign never waits for confirmation. So when Gus asks Claude to start a campaign, nothing changes until the second step is done, and when he asks to pause or stop one, no such step stands in the way.